# Troubleshooting Windows devices after a Claude Desktop rollout for Claude for Government

**Each user is asked to allow a gateway address after signing in.**
The policy values probably landed under `HKEY_CURRENT_USER`, where Claude Desktop asks every user to approve the gateway address (the address Claude for Government gives the app for model inference). If you deployed a `.reg` file produced by the **Export** menu in the app's configuration window, look at the line in square brackets and make it read:

```text
[HKEY_LOCAL_MACHINE\SOFTWARE\Policies\Claude]
```

**Some policy values seem to have no effect.**
Check whether the values are split across two registry hives. A single value under `HKLM\SOFTWARE\Policies\Claude` is enough for the app to disregard `HKEY_CURRENT_USER` completely. Put every Claude Desktop value in the hive that contains `bootstrapUrl`.

**The claude.ai sign-in option still appears.**
Confirm that the device policy includes this string value, in the same hive as the other keys:

```text
"disableDeploymentModeChooser"="true"
```

This key hides the claude.ai option. Do not skip it on the grounds that Claude for Government sends the same setting; the device profile is required to set it as well. On Claude Desktop 4.16336.0 or later, also confirm `"deploymentMode"="3p"`. Because the app reads managed configuration at launch, have the user fully quit it, including from the system tray, and reopen it.

**Cowork is not ready on a device.**
Cowork, the agentic workspace in Claude Desktop, depends on a Windows optional feature named **Virtual Machine Platform**. Verify that the feature is enabled on the affected machine.